A code-review agent on Claude Haiku 4.5 reads many files in sequence and reasons after each. The developer's config validator refuses any reasoning allowance larger than the response limit, which feels too tight for such a long loop.

The validator is right in only one case. In the Claude API's manual extended thinking, `budget_tokens` is the target for thinking tokens, and ordinarily it must be less than `max_tokens` to leave room for the response.

Interleaved thinking, where Claude thinks between tool calls, lifts that rule. The budget then spans every thinking block in one assistant turn, meaning the whole tool-use loop, so it may be larger than `max_tokens`. On Claude Haiku 4.5 this requires the `interleaved-thinking-2025-05-14` beta header. With it, these Python SDK arguments to `client.beta.messages.create` are allowed:

```python
max_tokens=16000,
thinking={"type": "enabled", "budget_tokens": 24000},
betas=["interleaved-thinking-2025-05-14"],
```